A workspace on Claude Platform is the boundary that separates one set of Files API files from another. The Files API stores uploaded content under a `file_id`, and each stored file is reachable by every API key that has access to the workspace it was uploaded to. No narrower scope exists: the file carries no tie to the end user who supplied it, the conversation it was used in, or the session that was active at upload time.